**Q: I'm a new admin. We configured a lot of settings in the Enterprise Admin Console. Does Claude Code in the terminal pay attention to any of them?**

Yes, to many of them. Claude Code in the terminal follows fields that an administrator sets in the Enterprise Admin Console under **Organization settings > Desktop 3P**. The fields it follows are on six pages: **Connection**, **Capabilities**, **Connectors**, **Plugins**, **Telemetry & updates**, and **Appearance**.

Check each field you rely on, because not every one carries over. **Desktop telemetry export level** has no effect in the terminal, and the servers in **Managed MCP servers** aren't added there. Some fields also need a minimum version: **Built-in tool policy** requires Claude Code 2.1.339 or later, and **Allow local MCP servers** requires Claude Code 2.1.335 or later.